A consultant has inherited a client's booking system and two competing proposals for repairing it. She needs to learn what is broken or missing, which problems matter most, and what to do about each one.

The Abo Fles plugin in the Claude marketplace includes an agent for this kind of work, `abofles-analyst`. The plugin assigns its agents to sides, or roles, and this agent's side is Analyse. According to the listing, `abofles-analyst` finds bugs, risks and gaps, and it compares options. What it returns is a set of ranked findings with a fix for each. That output lines up with the consultant's needs: the ranking shows the order of the problems, every finding arrives with its own fix, and comparing options covers her two proposals.